**Hooking compaction, model switches and the session lifecycle (TypeScript Agent SDK)**

Compaction and model switches each have a pair of hook events in the TypeScript Agent SDK: `PreCompact` and `PostCompact`, then `PreModelSwitch` and `PostModelSwitch`. Sessions are covered by `SessionStart`, `SessionEnd` and `Setup`, and prompts by `UserPromptSubmit` and `UserPromptExpansion`. The remaining events in this group are `Stop`, `StopFailure`, `Interrupt`, `Notification` and `MessageDisplay`. Every one of these names is a valid value of the `HookEvent` type.

```typescript
const compaction: HookEvent[] = ["PreCompact", "PostCompact"];
const modelSwitch: HookEvent[] = ["PreModelSwitch", "PostModelSwitch"];
const prompts: HookEvent[] = ["UserPromptSubmit", "UserPromptExpansion"];
```